`/product-legal:cold-start-interview` is the command that starts the setup interview of the `product-legal` plugin in Anthropic's anthropics/claude-for-legal repository. It accepts two flags named in its description. `--redo` re-interviews the user. `--check-integrations` skips the interview and only re-probes the connectors.

```
/product-legal:cold-start-interview
```

```
/product-legal:cold-start-interview --check-integrations
```